An agent's entry in `claude-lock.json`, the lockfile that `ant apply` (`ant` CLI 1.30.0 or later) writes, has `kind`, `id`, `version`, `hash`, and `stamp`. The `id` is the value you use to start a session with that Claude API agent. At the top level, the file also holds `"version": 1` and an `origin` with `base_url`, `organization_id`, and `workspace_id`.

```json
{
  "version": 1,
  "origin": {
    "base_url": "https://api.anthropic.com",
    "organization_id": "1b0c2a4d-6c1f-4f0e-9a57-2e8d1c3b4a5f",
    "workspace_id": "wrkspc_01JwQvzr7rXLA5AGx3HKfFUJ"
  },
  "resources": {
    "./agents/summarizer.md": {
      "kind": "agent",
      "id": "agent_011CYm1BLqPXpQRk5khsSXrs",
      "version": "1",
      "hash": "d23251c8d99b3613a64f3f8d87f5fad4",
      "stamp": "1"
    }
  }
}
```